Skills change the shape of the `container` value that a manual Claude API loop sends. Ordinarily the loop stays in the same code execution container by passing the last `container.id` as a bare ID. With Skills, the ID moves inside an object next to the skills list, shown here in Python form:

```python
container={"id": <id>, "skills": [...]}
```

Here `<id>` is the most recent `container.id` received. Without that ID, a turn resumed after `pause_turn` runs in a new container and loses the files written earlier.